**The test profile step in nextflow-development**

In the `nextflow-development` skill of Anthropic's Bio-Research plugin, Step 3 runs the chosen nf-core pipeline with its test profile. This validates the environment on small data, and it must pass before real data is run. The general form fills in a pipeline name and a pinned version:

```bash
nextflow run nf-core/<pipeline> -r <version> -profile test,docker --outdir test_output
```

For rnaseq, the skill gives this concrete command:

```bash
nextflow run nf-core/rnaseq -r 3.22.2 -profile test,docker --outdir test_rnaseq
```